When writing the body that defines an agent in Claude Managed Agents, a developer places the model, the system prompt, the tools and every other setting directly in the outermost object. Nesting them under an `agent` key is the wrong shape. This layout is what is meant by calling the agent API flat: `model`, `system`, `tools` and the rest are top-level fields.

```json
// Wrong: wrapped
{"agent": {"name": "Helper", "model": "claude-opus-5-6"}}

// Right: flat
{"name": "Helper", "model": "claude-opus-5-6"}
```